One credential, two outcomes: a brewery collective's developer gets Claude spend per project from the parent organization's key, but the same key returns `400` once she asks for spend per cost code.

Her script calls the Usage and Cost Analytics API, whose reports by project and project tag are in beta (header `analytics-usage-cost-2026-08-24`). A parent organization's key is treated differently for each dimension:

- **Project tag:** grouping or filtering by a project tag with the parent's key returns `400`. She needs each child organization's Analytics API key instead, so the cost-code report becomes one request per brewery.
- **Project:** grouping or filtering by project with the parent's key returns `400` when an organization that the request reads doesn't have access to project tags.

Her per-project request would therefore fail too if it read a brewery without that access.